A technician handed a ranked list of possible causes should not have to accept it on trust, and should be able to look up what was actually done to fix things last time. To allow this, every candidate cause for a breakdown comes with its specific supporting evidence, prior work order numbers included. The requirement is called the citation rule, and it governs the breakdown-diagnosis skill in the Claude for Manufacturing plugin from Anthropic.